A solutions architect has a whiteboard session tomorrow with an events agency that runs webinars on Zoom. He has to sketch how their server will both change things in Zoom and hear back when a webinar or recording event occurs.

The guide "Server-to-Server OAuth With Webhooks," from the partner-built Zoom plugin in Anthropic's knowledge-work-plugins repository, gives him a four-step architecture:

1. The backend periodically requests a Server-to-Server (S2S) access token.
2. The backend calls Zoom REST API endpoints to create or update resources.
3. Zoom calls the agency's webhook endpoint for events (meeting, webinar, recording and so on).
4. The webhook handler verifies authenticity and enqueues asynchronous work.

In steps 1 and 2 the backend starts the traffic. In step 3 Zoom starts it, and step 4 is how the backend responds: it checks that the request is authentic and queues the processing for later.